A key/value array is the schema shape to use with Claude structured outputs when an object's keys can't be known ahead of time. Every item carries a `key` and a `value`, both required, so the names become data instead of schema properties:

```json
{
  "type": "array",
  "items": {
    "type": "object",
    "properties": {
      "key": { "type": "string" },
      "value": { "type": "string" }
    },
    "required": ["key", "value"],
    "additionalProperties": false
  }
}
```